**Why does the MCP tunnel's proxy check IP addresses at all? I'm trying to understand what we'd lose by switching that off.**

You would lose the proxy's protection against server-side request forgery. In the Claude Enterprise MCP tunnel stack, `mcp-proxy` connects only to the addresses permitted by `upstream.allowed_ips`, and that IP validation is its defense against such forgery.

Two settings remove the protection: listing `0.0.0.0/0` in `upstream.allowed_ips`, and using `disable_ip_validation`. Neither is the right response when the proxy logs `IP validation failed` for an MCP server. Leave validation on and decide whether the address is legitimate. If it is, allow the narrowest range that covers it in `upstream.allowed_ips`.